**I belong to two organizations on claude.ai. I made an Admin API key, pointed it at the Claude Desktop `desktop_config` URL, and got 404. I've triple-checked the URL, so why "not found"?**

The organization may be the culprit. The Admin API's `desktop_config` endpoint answers `404` when the key was created in any organization other than the one that holds your Claude Desktop deployment. As the Primary Owner, switch to the deployment's organization at claude.ai, then create a key under **Organization settings > API**. If `read:desktop_config` and `write:desktop_config` aren't offered as scopes, check that you are in the right organization. A `404` has other causes too: a missing `x-api-key` header, a malformed key, or a read made before any configuration has been saved.